An invoicing app notifies accountants when its agent finishes reconciling a batch. The developer copied the event name from her live stream handler into her webhook handler, and the notification never fires.

The names differ between the two channels. In Claude Managed Agents (beta), the session event stream reports an idle session as `session.status_idle`, while the webhook event is called `session.status_idled`. Webhook event types are listed separately from stream types, and some of their names do not match, so a webhook handler should be written against the webhook names.

Persisted event type strings follow the pattern `{domain}.{action}`: `user.message`, `agent.tool_use` and `session.status_idle` are examples. The part before the dot can be used to group events by domain. Event deltas, which exist only on the stream, are the exception to this convention, so routing code should not assume that they fit it.